**Two batch request templates compared: document analysis and quick classification**

Requests in a Claude Message Batch, which is processed asynchronously, are described in Python with `MessageCreateParamsNonStreaming`. Two of Anthropic's examples fill it in quite differently.

*Template A* suits many questions about one large text. The shared material lives in a single `system` list, and the block holding the document is marked for prompt caching, a feature that works inside batches.

```python
shared_system = [
    {"type": "text", "text": "You are a literary analyst."},
    {"type": "text", "text": large_document_text,
     "cache_control": {"type": "ephemeral"}}
]

params_a = MessageCreateParamsNonStreaming(
    model="claude-opus-5-6",
    max_tokens=16000,
    system=shared_system,
    messages=[{"role": "user", "content": question}]
)
```

All requests in the batch receive this same list, and `question` is the only part that varies.

*Template B* suits short, independent items.

```python
params_b = MessageCreateParamsNonStreaming(
    model="claude-haiku-5-5",
    max_tokens=1024,
    output_config={"effort": "low"},
    messages=[{"role": "user",
               "content": f"Classify as positive/negative/neutral (one word): {text}"}]
)
```

It shows that a batched request can choose its effort level, here `"low"`, by way of `output_config`. It also budgets 1024 tokens for a one-word reply. The reason is that thinking is on by default for Claude Haiku 5.5 and uses up part of `max_tokens`, so the cap needs headroom.

Both templates share one way of reading output. For a result whose type is `"succeeded"`, with `msg = result.result.message`, the text comes from this expression:

```python
next((b.text for b in msg.content if b.type == "text"), "")
```

It selects by block type rather than by position, returns the first text block's text, and yields an empty string if the message contains no text block.